Tools created with `betaZodTool` get a runtime check from the Claude TypeScript SDK's beta tool runner (`client.beta.messages.toolRunner`). Each input that Claude sends is compared with the tool's Zod `inputSchema`, and `run` executes only when the input passes. The check matters during streaming because the SDK's parser is tolerant and can let through input with a missing or mistyped field.

```typescript
import { betaZodTool } from "@anthropic-ai/sdk/helpers/beta/zod";
import { z } from "zod";

const lookupStock = betaZodTool({
  name: "lookup_stock",
  description: "Look up stock for a product",
  inputSchema: z.object({ sku: z.string() }),
  run: async ({ sku }) => `12 units of ${sku}`,
});
```